**Q: I keep seeing people talk about "settings" for Claude Code. What do they actually control, and where do they live?**

Settings in Claude Code are JSON keys that change its behavior. They decide which model it starts with, which actions it may take without asking you, which files it can't read, how it looks in your terminal, and what your organization enforces.

Claude Code reads these keys from JSON settings files, for example `~/.claude/settings.json` in your home directory. It checks several locations, and the location matters: the file that a setting comes from determines who the setting applies to. The same key can therefore affect only you, everyone in a project, or everyone in your organization, depending on where it is saved.